Someone unsure whether a social thread should seek agreement or provoke discussion can compare options before deciding. Asking for a safe version, a debatable version and a contrarian version of the same thread yields three different approaches to weigh against the goals of the post. Producing such strategic variations, anywhere from consensus-building to thought-provoking, is something Claude does on request in Claude.ai, and it gives the writer alternatives to test before picking one.